An admin at a manufacturing conglomerate is enabling safeguards on a third workspace, this one for a parts-lookup assistant. The Claude Console again presents a box about health data that must be ticked, although she dealt with it on the previous two workspaces.

The repetition is by design. On Claude Models on Google Cloud (Anthropic managed), the Claude Console shows a required checkbox about protected health information (PHI) every time Enterprise Frontier Safeguards (EFS, in beta) is turned on for a workspace, in one specific case. The organization already has access to EFS, and it holds both a Legacy Zero Data Retention (ZDR) arrangement and a Business Associate Agreement (BAA) with Anthropic.

She should expect this step for each additional workspace. EFS isn't a HIPAA-eligible service and isn't covered under the BAA, so PHI must not be sent to a workspace that uses it.